A finance systems analyst drafts a proposal that says the upgrade affects "everyone", skips the fallback because he is sure it will work, and schedules the announcement for launch morning. The change-request skill in Anthropic's Operations plugin, run as `/change-request`, ends with three tips, and his draft misses each one.

1. **Be specific about impact.** "Everyone" is not an impact assessment. A statement such as "200 users in the billing team" is.
2. **Always have a rollback plan**, meaning a plan to reverse the change. The skill's wording is "Even if you're confident, plan for failure."
3. **Communicate early.** The skill's reason: "Surprises create resistance. Previews create buy-in."

To follow them, he names and counts the affected team, writes down how to reverse the upgrade, and previews the change before launch.